A group DM in Claude Tag gets bundles from two places: the workspace's page and the **Slack** page. Bundles are sets of access that Claude uses in Slack. The **Slack** page covers every connected workspace and channel, and a workspace's page covers one workspace. Both pages are on the **Channels** tab under **Claude's access** at `claude.ai/admin-settings/claude-tag`.